Managed local (stdio) MCP servers started with commands like `uvx` or `npx` could fail to connect while they downloaded packages on first run, back when the default startup timeout was 10 seconds. On 2026-07-07, Claude Desktop v1.19367.0 fixed this for third-party (3P) deployments by lifting the default to 120 seconds and adding an option for the timeout, `startupTimeoutSec`.